**Q: Silences, filler words, mistakes in a Tella recording. One request to Claude handles all three, correct?**

Correct. The Tella connector for Claude, which brings a user's Tella video library into Claude, has a clean-up feature that covers exactly those three things. Tella's listing in the Claude marketplace describes it this way: "Clean up recordings: remove silences, filler words, and mistakes in one request."

Like the connector's other edits, the request is written in plain language in a chat with Claude. A message asking Claude to remove the silences, filler words and mistakes from a Tella tutorial is the kind of request that the feature describes.